**Nano Banana 2 and identity drift**

Nano Banana 2 (Gemini 2.5 Flash Image) is strongest at tight selfie crops, according to the QuickDesign skill in the `quickdesign` plugin of anthropics/claude-plugins-community. In full-body wide shots it can show identity drift, in which face details move away from those of the reference image. When identity fidelity is critical, the skill therefore prefers half-body or selfie compositions.